To show a student which document storage connectors really work, the setup report sorts them into three states. An integration that was not found gets ✗, together with the manual alternative the affected feature will use and directions for connecting it. One that is configured but impossible to probe gets ⚪, with a prompt to confirm it in the MCP settings. Only an integration that is connected and has been tested gets ✓. These marks are defined in the cold-start-interview skill of the law-student plugin in Anthropic's claude-for-legal repository.